$10,000 and five orders are the two thresholds that add reporting duties in StockPilot, the example inventory agent from Anthropic's Code with Claude 2026 Workshop W5. Above $10,000, a single purchase order must carry a one-line rationale that the ops team can copy into the ERP. Beyond five purchase orders in one task, Claude is told to finish with total committed spend on one line. Duplicate ordering is also barred when an open purchase order already covers a SKU's need. These rules sit under "Compliance" in the reorder-policy skill.